**Timeline: How Fast Three Claude-Based Products Reached Revenue Milestones**

Annual recurring revenue (ARR) milestones for three companies appear in Anthropic's article "Building AI agents for startups," dated November 3, 2025. They are ordered here by elapsed time. Each company has its own starting point, so the entries do not share a calendar.

**4 weeks: StackBlitz, $4M ARR.** The clock starts when StackBlitz integrated Claude into Bolt, with ARR at zero. According to the article, users saw application development costs fall by 99% while production-ready quality was maintained.

**Within 45 days: Genspark, $36M ARR.** The period runs from the launch of Genspark's Super Agent platform. Genspark built a multi-agent task automation system in which Claude acted as master coordinator for eight specialized AI models. Its AI-powered search engine served over five million users. The article also described an AI slides feature whose five minutes of automated research gave results equivalent to three hours of manual effort.

**Under six months: Lovable, $40M ARR.** Lovable let both non-engineers and developers build production-ready web applications through natural conversation with Claude, 20x faster than traditional coding by the article's account. More than one million active users used the platform each month, creating everything from SaaS products to internal tools without writing code.

The article presents StackBlitz as a case of speed without loss of quality, and it groups Lovable and Genspark under accelerating product development cycles.